# When thinking appears: in the stream and in the tool loop

Thinking is the work that Claude does before it answers. It is a stable feature of Claude Platform, available on the Claude API for models such as `claude-opus-5-5` and `claude-sonnet-5-5`. Anthropic's thinking documentation teaches it through a pair of worked examples, "Streaming thinking summaries" and "Build an agent that thinks across tool calls". Each one answers a question about timing.

**When does the user see the reasoning?** "Streaming thinking summaries" deals with a response that arrives piece by piece. The application puts the thinking text on screen while it is still coming in, and the answer follows it. That early text is a summary, not the raw thinking. A different model writes it from Claude's full thinking and keeps the key ideas, and no value of the `display` setting returns the raw version. An application that wants the answer to start sooner can use `"omitted"`, which sends no thinking text ahead of a streamed answer. The full thinking is billed either way.

**When does the agent reason?** A single burst of planning at the outset is not the only pattern. In "Build an agent that thinks across tool calls", the agent reasons in the gaps between one tool call and the next, so thinking can happen in the middle of a task as well as at its start. During such a tool loop, the application has to store the thinking blocks and send them back.

Neither pattern means that thinking shows up every time. With adaptive thinking, Claude determines for each request whether to think, so one conversation can mix turns that have thinking with turns that have none. Claude Fable 5.2 thinks before almost every reply at `high` effort and higher.